A storage engineer writes that her design is "faster" and asks the legal team whether that counts as a sign of something new. The invention-intake skill in Anthropic's claude-for-legal ip-legal plugin treats such claims with care: "faster," "smaller" and "cheaper" are sometimes unexpected and sometimes obvious. Its novelty screen lists three green flags (✓). The first is a new mechanism, meaning a new way of doing the thing and not a new application. The second is a new combination whose result is unexpected, not just additive. The third is solving a problem the field had not solved, where the disclosure explains why prior approaches failed and how this one does not. Because the screen reads only the disclosure's own description, her write-up should explain how the design works. Ambiguous cases get 🟡 for a prior-art search.